**Summing large expense data outside the context window**

Expense records with receipt URLs, approval chains and merchant details consume many tokens when a model reads them all. The November 24, 2025 Claude Cookbook example avoided that cost: `claude-sonnet-4-6` wrote Python that parsed each employee's records, kept only approved items in the travel category, and added up their amounts. The large data set was handled by code and was not read through the model's context window. That work took place in the code execution environment, using programmatic tool calling (PTC), a Claude API beta (`advanced-tool-use-2025-11-20`).

```python
expenses = json.loads(expenses_results[i])
travel_total = sum(expense['amount'] for expense in expenses
                   if expense['category'] == 'travel' and expense['status'] == 'approved')
```